Halfway through writing a setup script for an online coding course, an instructor reaches the call that starts Claude on a student exercise and finds that it asks for an identifier she does not have yet, one for the place where the work happens.

That value is the ID of an environment in Claude Managed Agents. In the PHP SDK, an environment is created from a `name` and a `config` array:

```php
$environment = $client->beta->environments->create(
    name: 'my-dev-env',
    config: ['type' => 'cloud', 'networking' => ['type' => 'limited', 'allow_package_managers' => true, 'allow_mcp_servers' => true]],
);
echo "Environment ID: {$environment->id}\n"; // env_...
```

The returned `$environment->id` starts with `env_`, and it goes into `environmentID` on `$client->beta->sessions->create`. In-code creation suits programmatic provisioning during setup. Otherwise, the recommended approach is a version-controlled file synced with `ant apply`.